**Approval-required domain entries as seen through the Claude Tag API**

A domain entry that requires approval is presented by the Claude Tag API as a block entry, with `action` of `{"type": "block"}` and `read_only` set to `true`. It also acts like one and refuses the requests that it matches. The response has no field that marks the approval requirement, so the entry can't be told apart from other read-only block entries in the Bundle. Because it is read-only, updates and deletes return `400` with `domain_read_only`. The Claude Tag API is a beta for Claude Enterprise organizations only.